A product engineer asks for variations on a motor mount that was modeled in place inside a larger machine. He does not want to open the full machine afterward and find that its links to the mount no longer work.

The design-space-explore skill in Anthropic's Claude for Manufacturing plugin checks the CAD model for external references, which are references to geometry in another document such as an assembly context or a derived part. When it finds them, it records `external_references_present`, but the skill treats this as a warning and not just a logged flag. It tells Claude to speak up before generating, to name what is referenced, and to say that variant generation can break it.

The engineer can then decide whether to proceed with the risk understood, rather than discover a broken assembly reference after the batch runs.